Rotating key material is the only key change that Claude Platform supports on a workspace with a customer-managed key (CMEK) attached. A CMEK is a key held in your own AWS KMS, Google Cloud KMS or Azure Key Vault, which Anthropic uses to encrypt your data. Rotation happens within the same key and needs no change in the Claude Console. The attachment itself is permanent: you can't detach the key, and you can't swap in another one. Using a different key means creating a new workspace for it.